**Which file names does the Files API reject?**

*Claude Files API, 400 on a file named `reports/q3:final.txt`. What are the naming rules?*

That name breaks the rules twice, because `/` and `:` are both forbidden. A Files API file name must be between 1 and 255 characters long, and it can't include any of these:

- `<` and `>`
- `:` and `"`
- `|`, `?` and `*`
- `\` and `/`
- Unicode characters 0–31

A name that is empty, too long or contains a forbidden character gets a 400 error for an invalid file name. Something like `reports-q3-final.txt` satisfies the requirements. Pick the name carefully before uploading, since files cannot be renamed afterward; getting a different name means uploading a new file.